A new estimator asks Claude to cost a run of brackets, but nobody at the shop ever recorded what machine time costs per hour. He expects the gap to be filled with a typical figure. The quote-build skill in Claude for Manufacturing rules that out. When a rate is not on file at all, meaning no `MFG_*` variable, nothing confirmed and no placeholder in the plant profile, Claude is told not to substitute a plausible one. It produces the cost buildup as far as the point where the rate is needed, then says exactly which rate is missing and which lines it blocks. The skill gives its reason plainly: a quote built on an invented burden rate is wrong in a way nobody will catch until the job runs.